**Searched the AWS console for "storage destination" and found nothing. Is that an S3 resource I forgot to create for EFS?**

You didn't miss anything in AWS. A storage destination is the Claude Console's record of your bucket when you use customer-owned storage with Enterprise Frontier Safeguards (EFS), which is in beta. The bucket itself lives in your own cloud account.

To add one, go to the Data retention page in the Claude Console (https://platform.claude.com/data-controls/retention) as an Organization Admin and select **Organization** at the top. Find **Storage destinations** and click **Connect storage**. If you began that dialog earlier and left it unfinished, click **Finish setup** instead. Sign in to the Anthropic organization whose workspaces will use the bucket, since the bucket's roles accept only that organization's ID.